Suppose a student wants an assistant that finds out the learning goal before helping, responds with questions in place of direct answers, and confirms comprehension ahead of each new concept. The student also wants practice problems built on the current material and reminders of how it connects to earlier learning. Asking Claude or another AI assistant for those five behaviors is how the AI Fluency for Students course on Claude Academy recommends establishing the role of an AI learning partner.